A computer science student, working on a class project in Rust, has stumbled on a security hole in the library she uses to reach the Claude API. She has never written to a vendor about such a thing and wonders what her message should contain.

For the Anthropic SDK for Rust, the security policy in the anthropics/anthropic-sdk-rust repository names four items that a vulnerability report should carry:

- a description of the vulnerability
- steps to reproduce it
- its potential impact
- a suggested fix, if the reporter has one

The policy asks for as much of this as the reporter can provide, so the student does not need every item before writing. If she cannot propose a fix, she can still describe the flaw, list the steps that trigger it and explain its potential impact, then email the report to security@anthropic.com or use Anthropic's HackerOne submission form.